Encounter, a FHIR R4 resource, requires `status` and `class`, while `subject` and `period` are optional (0..1). This comes from the resource examples reference of the `fhir-developer` skill in Anthropic's Claude for Healthcare plugin, which also notes that `class` uses a Coding directly and not a CodeableConcept. In the skill's sample, `system`, `code` and `display` therefore sit straight inside `class`:

```json
{
  "resourceType": "Encounter",
  "status": "in-progress",
  "class": {"system": "http://terminology.hl7.org/CodeSystem/v3-ActCode", "code": "AMB", "display": "ambulatory"},
  "subject": {"reference": "Patient/123"},
  "period": {"start": "2024-01-15T09:00:00Z"}
}
```